Two conditions together cause Claude to update the numbers on a Claude Data dashboard: a person opens it, and its data is due for refreshing. There is no fixed schedule running the refresh. Re-querying is instead handled intelligently, taking into account a specified interval and the patterns in how users access the dashboard, by the feature named Refresh data.